**Why customers hear nothing when their Linked billing connection ends with the app**

No email from Anthropic reaches customers when a developer removes a Linked billing app, so the developer should announce the removal first. The effects cover everyone: requests that bill a customer get refused, the client ID goes dead, every OAuth token is revoked, and no customer stays linked. These are the results of deleting the app, a step in the Claude Platform OAuth beta that has no undo.